Ecommerce, SaaS, and service websites that need to build transactional emails, such as order updates or verification codes, are the stated audience for a set of 8 skills in the Claude marketplace on claude.com. Those 8 skills come as one plugin, which is listed under the name "Transactional Email & Deliverability - Automations.app".